**`claude mcp list` as a check on `managed-mcp.json`**

`claude mcp list` shows the MCP servers Claude Code has, which makes it a test of whether an administrator's `managed-mcp.json` is in effect. Run it on a managed machine:

```
claude mcp list
```

The output should contain only the servers in the file, plus any provided through the `managedMcpServers` managed setting. If the user's own servers still show up, Claude Code isn't reading the file. Check the file's path and the permissions on its parent directories.